Porting Claude Managed Agents (beta) code between Python, TypeScript and Ruby leaves the namespace names unchanged, because Anthropic's SDKs for those three languages spell them alike. In each one the path is lowercase, dotted, and passes through `beta` on the client. Session operations are found under `client.beta.sessions`, and agent operations under `client.beta.agents`.